**To save resources on our self-hosted Claude Tag runners, can several sessions share one container or a common disk?**

Avoid that. In a Claude Tag self-hosted environment, where sessions run on runners inside your network, give each session its own container. Sessions that share a container or a disk can read and change each other's local copies of transcripts and memory. That exposure includes memory from private channels and from group DMs, so a session started in one channel could reach material that came from a private conversation elsewhere. The risk covers modification as well as reading. Note that the warning names disks too, so separate containers that share a disk still leave those local copies open to other sessions.